Inspecting `agent` won't reveal whether a thread was delegated by the coordinator or created for a dynamic workflow run, when the agent is one listed in `workflows.predefined_agents`. Claude Managed Agents (beta) puts that agent's snapshot on the run's thread, matching what a roster agent's thread shows. A separate field settles it. That field is `null` on threads outside a run and set to the run's ID on threads inside one, both on the thread and on its `session.thread_created` event, and it also groups a run's threads together. Its name is `workflow_run_id`.